**What `summarize_long_document()` does in the Claude Python SDK example**

`summarize_long_document()` performs meta-summarization with the Anthropic Python SDK. It takes the text and a list of details to extract, with defaults of `model="claude-opus-5-6"` (Claude Opus 5.6) and `max_tokens=16000`. `chunk_text()` cuts the text into 20,000-character pieces, `summarize_document()` runs on each piece, and one last `client.messages.create` call combines the chunk summaries.

```python
import anthropic

client = anthropic.Anthropic()


def summarize_document(
    text, details_to_extract, model="claude-opus-5-6", max_tokens=16000
):
    details_to_extract_str = "\n".join(details_to_extract)

    prompt = f"""Summarize the following sublease agreement. Focus on these key aspects:

    {details_to_extract_str}

    Provide the summary in bullet points nested within the XML header for each section. For example:

    <parties involved>
    - Sublessor: [Name]
    // Add more details as needed
    </parties involved>

    If any information is not explicitly stated in the document, note it as "Not specified". Do not preamble.

    Sublease agreement text:
    {text}
    """

    response = client.messages.create(
        model=model,
        max_tokens=max_tokens,
        system="You are a legal analyst specializing in real estate law, known for highly accurate and detailed summaries of sublease agreements.",
        messages=[
            {"role": "user", "content": prompt},
        ],
    )

    return next(block.text for block in response.content if block.type == "text")


def chunk_text(text, chunk_size=20000):
    return [text[i : i + chunk_size] for i in range(0, len(text), chunk_size)]


def summarize_long_document(
    text, details_to_extract, model="claude-opus-5-6", max_tokens=16000
):
    details_to_extract_str = "\n".join(details_to_extract)

    chunk_summaries = [
        summarize_document(
            chunk, details_to_extract, model=model, max_tokens=max_tokens
        )
        for chunk in chunk_text(text)
    ]

    final_summary_prompt = f"""

    You are looking at the chunked summaries of multiple documents that are all related.
    Combine the following summaries of the document from different truthful sources into a coherent overall summary:

    <chunked_summaries>
    {"".join(chunk_summaries)}
    </chunked_summaries>

    Focus on these key aspects:
    {details_to_extract_str}

    Provide the summary in bullet points nested within the XML header for each section. For example:

    <parties involved>
    - Sublessor: [Name]
    // Add more details as needed
    </parties involved>

    If any information is not explicitly stated in the document, note it as "Not specified". Do not preamble.
    """

    response = client.messages.create(
        model=model,
        max_tokens=max_tokens,
        system="You are a legal expert that summarizes notes on one document.",
        messages=[
            {"role": "user", "content": final_summary_prompt},
        ],
    )

    return next(block.text for block in response.content if block.type == "text")
```